"Data Sources & References" is the appendix that lists every source in a report produced with the initiating-coverage skill from Anthropic's anthropics/financial-services repository. Task 5 (Report Assembly) tells Claude to organize it into five categories: SEC filings (10-K, 10-Q, DEF 14A and 8-K, with EDGAR links), earnings calls with transcript links, company materials such as investor presentations and press releases, industry reports (Gartner, Forrester, etc.) and news articles. All sources need dates. The skill marks one rule as critical: URLs must be clickable hyperlinks, not plain text.